**If I list several addresses for alerts on our self-hosted Claude Managed Agents server, does each person get a separate blind copy? I figured it worked like BCC.**

It doesn't behave like BCC. Every alert email from a self-hosted Claude Managed Agents server goes to all the addresses in `mail.recipients`, and each recipient can see the others. With these lines in the `mail` block of the settings file:

```yaml
  recipients:
    - alerts@example.com
    - user@example.com
```

both addresses receive each risk detection alert, and each reader sees that the other was included. Since the whole list gets every message, add only people who should receive all alerts. Write plain addresses, because entries in `mail.recipients` can't have a display name.